A water utility's developer has Claude entering meter readings into an aging Windows program. Occasionally a keypress request names a key her automation library can't press, and she had assumed something upstream would filter those out.

She is using the beta computer toolset in the Claude TypeScript SDK, where the driver (her code that operates the desktop) is responsible for validation. Neither the Python nor the TypeScript SDK should be relied on to check a call's input. The driver inspects the fields it uses and throws `ToolError` (raises it in Python) when a call can't run. Claude reads that message and can send a corrected call.

```typescript
import { ToolError } from "@anthropic-ai/sdk/helpers/beta/toolsets";

// Inside her driver class; knownKeys is her own set of key names.
protected override async key(
  ctx: BetaToolsetCallContext,
  input: BetaComputerKeyInput
): Promise<void> {
  if (!knownKeys.has(input.text)) {
    throw new ToolError(`Unknown key: ${input.text}`);
  }
  await this.display.press(input.text, input.repeat ?? 1);
}
```